A failing `check:seps` CI job on a Model Context Protocol (MCP) Specification Enhancement Proposal (SEP) can result from skipping the renumbering work, which ends with running `npm run generate:seps` after the file is renamed and its header updated. These edits go in a follow-up commit, so amending or force-pushing is unnecessary. On PR #1850, the file becomes `seps/1850-<slug>.md` and the title becomes:

```
sep(SEP-1850): <description>
```

Subsequent pull requests on that proposal link to it in their description and reuse `SEP-1850` as scope. The digits match because the PR number serves as the SEP number.